Claude Managed Agents memory, the beta feature that uses memory stores to keep information across sessions, is not eligible for zero data retention (ZDR). One exception exists: self-hosted Managed Agents under Legacy ZDR. Sessions in Managed Agents are stateful resources, and a session's transcript persists until the developer deletes it.